Whether a bad model pairing blocks a request or merely costs one piece of guidance depends on when Claude Managed Agents (beta) detects it. At agent save, and again at session creation, the result is a 400 validation error. At the start of a consultation, the session survives and just that consultation fails. A pairing passes when the consulted model clears a minimum capability level and the agent's model doesn't exceed it, as with `claude-opus-5-6` advising `claude-sonnet-5`. Advisors aren't offered on Amazon Bedrock; elsewhere, look up valid pairs in the advisor tool's model compatibility table.